**Writing an on-call runbook for Linked billing. If billing stops for a customer who's still on the old `org:` scope, what do I check?**

Check two things for a customer who approved only the deprecated `org:billing_attribution` scope in Linked billing (beta, part of Claude Platform OAuth):

1. **Did the customer's connection end?** The connection is their link to your app, and billing them stops when it ends.
2. **Did someone turn off operator-only authentication?** With it off, only customers' own access tokens can bill. This customer has no token of their own and is billed only as the operator service account, your back end's identity, so billing them stops.

Separately, if the operator service account was archived, nothing can bill as your app until the app has a new one.